Overnight, an agent reorganizes the photo archive of a regional newspaper, and its builder wants fewer and shorter tool calls on easy folders. The paper has not yet picked a cloud for this Claude Managed Agents workload.

Lowering the effort parameter fits, since effort applies to every output token and lower levels mean fewer, terser tool calls. In Managed Agents, `effort` goes on the agent's model object or in a session's model override. Left unset, a default level applies, and for some models it differs from the Messages API default.

Three cloud platforms list effort for Managed Agents. Claude Models on Google Cloud (Anthropic managed) lists 18 models, Amazon Bedrock lists 17 and Claude Platform on AWS lists 15. Amazon Bedrock (bedrock-runtime), Claude Models on Google Cloud (Google managed) and both Microsoft Foundry hostings list effort for the Messages API only, which removes them from this comparison.